**Q: I listed about fifty skills in my subagent's `skills` field. I assume the ones past some limit are simply unusable?**

Only half right. There is a limit: since Claude Code 2.1.295, a subagent preloads at most 32 skills from its `skills` field, and each skill is preloaded once. But the skills beyond that are not necessarily out of reach. A subagent that has the Skill tool can still invoke the rest. So with fifty listed, no more than 32 are preloaded, and access to the remainder depends on whether that subagent has the Skill tool.